The assistant-ui × Claude Managed Agents quickstart, in `managed-agents/assistant-ui` of anthropics/claude-quickstarts, needs Node 22 or later and an Anthropic account with Managed Agents access. These commands check the version, install the dependencies and, once auth and provisioning are done, start the app:

```bash
node --version
npm install
npm run dev
```

The app then opens at http://localhost:3000. An included `.npmrc` pins the public npm registry so that a machine-wide mirror config doesn't get in the way of `@assistant-ui`.